An 80% reduction in incident triage time was one of three figures that Anthropic reported for a Claude Code customer in an article on code performance dated October 6, 2025. The other two were 50% weekly active usage across engineering teams and 1M+ lines of AI-suggested code in 30 days. All three belong to Ramp, which, by the article's account, uses the agentic terminal coding tool across hundreds of services to speed up delivery.